An engineering manager at a fashion marketplace is estimating how many weeks it will take to move her assistants to a different cloud, and she expects model names to be scattered through the code. In Anthropic's commerce-agents repository the model is just a string in the config. Each role config has `model` and `memory_model`, and the merchant config adds `analysis_model`. The SDK runtimes copy the model into their options, and the manifests set it as `model.id` in `agent.yaml`. Because the runtimes read only the Claude version out of the id, a platform move is a config change. Her estimate should still include one check: id grammar differs by platform, so each id must be confirmed against the target platform's catalog.